**Q: In Python I was about to add `effort="high"` as its own argument beside `name` when creating a Claude Managed Agents agent. Right spot?**

Move it down a level. In Claude Managed Agents (beta), `effort`, `speed` and `inference_geo` live inside `model`, which then takes its object form with the model ID under `id`:

```python
agent = client.beta.agents.create(
    name="Coding Assistant",
    model={
        "id": "claude-opus-5-6",
        "speed": "standard",
        "effort": "high",
        "inference_geo": "global",
    },
)
```

When you have none of these to set, a bare string such as `model="claude-opus-5-6"` is accepted too. The create response echoes your configuration and fills in defaults for the `model` fields you left out, such as `effort`.